**Q: New to Claude Code. A permission prompt offered me an option about the `.claude` folder. What am I agreeing to if I pick it, and for how long?**

Picking it lets Claude edit files in the project's `.claude` folder, or in `~/.claude` in your home directory, and the permission lasts for the session.

The option's wording was updated in Claude Code 2.1.265 (September 8, 2026) so that it says what it actually allows. That release described a change to the text of the option, making the scope clear: file edits, in those folders, for the session. On an older version the option may be worded differently, and `claude --version` shows which version you have installed.